**Reserved marketplace names: `inline`, `builtin`, `skills-dir`, `synced`, `claude-plugin-test`**

These five strings cannot serve as the `name` of a Claude Code plugin marketplace, the catalog defined in `marketplace.json`. For `inline`, `claude plugin validate` prints `Marketplace name "inline" is reserved for --plugin-dir session plugins`, and the other four have variants of that message. Each is an Error on the `name` field. A separate Error on the same field, `Marketplace name impersonates an official Anthropic/Claude marketplace`, appears when the chosen name imitates an official one.